Several names dropped in the move from 0.x to 1.x of the `anthropic` Python SDK have a direct substitute. For example, `anthropic.Transport` becomes `httpx2.BaseTransport`. Two prompt constants are the exception: they were deleted outright and 1.x offers no replacement name to import. Those constants are `anthropic.HUMAN_PROMPT` and `anthropic.AI_PROMPT`, and 1.x code cannot refer to either.